**Q: I tried to generate my auto mode config in a Claude Code cloud session and got `/auto-mode-setup isn't available in this environment.` Is my version too old?**

That message comes from where you ran the command. In a cloud session, Claude Code prints `/auto-mode-setup isn't available in this environment.` Run the command in an interactive session in your terminal instead. There it drafts the `autoMode.environment` entries that tell the auto mode classifier which repos, buckets, and domains you trust, and writes them to `~/.claude/settings.json` if you accept.

An outdated version produces a different message, `Unknown command: /auto-mode-setup`. If you see that one in your terminal, run `claude --version` and compare it with the minimum for your plan.